**Troubleshooting: errors after upgrading an early Anthropic Java SDK version**

These entries cover Java projects that move between 0.x releases of the Anthropic Java SDK (`anthropic-sdk-java`).

*The client throws because of Jackson.* Jackson is the JSON library that the SDK checks for compatibility. Version 0.7.0 (2025-03-06) began detecting Jackson versions that are binary incompatible. Version 0.9.0 (2025-03-25) went further and made the client throw when it meets an incompatible version. Check which Jackson version your build resolves. The 0.9.0 release also added support for a lower Jackson version.

*Imports of SDK classes no longer resolve.* Check whether the upgrade crossed 0.8.0 (2025-03-13). That release made a breaking change that moved classes into subpackages and shortened their names. Look up each missing class under its new package and its shorter name.

*Exception handling around client calls looks out of date.* Version 0.3.0 (2025-02-21) removed checked exceptions from the client. A checked exception is one that the Java compiler forces a caller to catch or declare, so revisit handlers and `throws` clauses that were written only to satisfy the compiler. The same release added `AsyncStreamResponse#onCompleteFuture()` and made `JsonField#asX()` work for known values.

*An enum that the code referenced is missing.* Version 0.2.0 (2025-02-12) removed unnecessary enums from the client, so code from 0.1.0 may point to one that was dropped.

*Outgoing requests carry timeout headers that were not there before.* This is expected from 0.2.0 onward, because that release started sending client-side timeout headers.